An event-planning product uploads a conference schedule for Claude to read. The schedule is useless a week later, and the PHP developer would like the upload to lapse by itself at that point.

The Claude Files API supports this with `expiresInSeconds`, a parameter of `$client->files->upload()` in the Anthropic PHP SDK (0.43.0 or later, no beta header). It takes a whole number of seconds, counted from the upload, between 3,600 (1 hour) and 7,776,000 (90 days). One week is 604,800 seconds, which falls inside that range:

```php
use Anthropic\Core\FileParam;

$schedule = $client->files->upload(
    file: FileParam::fromString($content, 'schedule.txt', contentType: 'text/plain'),
    expiresInSeconds: 604800,
);
```

A ten-minute or six-month lifetime would lie outside the allowed range. The clock starts at upload, so the developer counts from that moment, not from the conference's first day.